**Microsoft 365 connector: available in Chat**

The Microsoft 365 connector in Claude for Government works in Chat in Claude Desktop once the member has signed in with their Microsoft work account. Cowork is not a requirement, and neither is Advanced file analysis. A member who has selected **Connect** and completed sign-in can use the connector in Chat to reach Microsoft 365 content that they can already open themselves.